Priyanka, a data engineer at a logistics firm, has just installed Claude Code, the agentic coding tool that runs in the terminal. Her company reaches its models through Google Cloud, and she is unsure which project, region and credentials to wire up by hand.

Claude Code 2.1.98 added an interactive Google Vertex AI setup wizard for this case. Priyanka opens the login screen and selects "3rd-party platform". The wizard then guides her through four things: authentication with GCP (Google Cloud Platform), configuration of the project and region, verification of her credentials, and model pinning, which fixes the model her setup uses. Because credential verification is one of the wizard's steps, checking her credentials happens during setup itself.